A tutoring company's backend developer wants every lesson saved without keeping large video files on her own server. Her bot already joins sessions through the Zoom Video SDK for Linux, a C++ library.

Cloud recording stores the session in Zoom's cloud. The video-sdk/linux skill in the partner-built Zoom plugin, part of the anthropics/knowledge-work-plugins repository, shows the pattern. She gets an `IZoomVideoSDKRecordingHelper` from the SDK object with `getRecordingHelper()`, asks whether recording may begin, and starts it only when the answer is `ZoomVideoSDKErrors_Success`:

```cpp
IZoomVideoSDKRecordingHelper* rec = video_sdk_obj->getRecordingHelper();
if (rec->canStartRecording() == ZoomVideoSDKErrors_Success) {
    rec->startCloudRecording();
}
```

`canStartRecording()` is compared against a named result code, so any value other than success skips the call to `startCloudRecording()`.